# Documents in, documents out: files and Skills on Claude Platform

Office work often starts with one document and ends with another. Claude Platform has features for the reading side, for the producing side, and for moving files between them.

On the reading side, PDF support lets an application send a PDF to Claude. Claude reads more than the running text: pictures, charts and tables in the file are available to it as well. A supplier brochure whose prices sit in a table and whose dimensions appear in a drawing can therefore be sent as a PDF.

On the producing side are Agent Skills. A Skill is a reusable package made of instructions, metadata and, optionally, scripts. Claude uses a Skill automatically when it is relevant to the task. Skills come from two places. Anthropic offers pre-built Agent Skills for PowerPoint, Excel, Word and PDF files. Custom Skills are written by you and uploaded to your workspace, which makes them the place for conventions particular to your organization.

The Files API connects both sides. An input is uploaded a single time and then identified by its `file_id` in later requests. Files created by skills or by the code execution tool are downloaded through the same API.

Consider a purchasing team comparing office furniture:

1. The application uploads three supplier brochures through the Files API.
2. Claude reads the price tables and product pictures in the PDFs.
3. The pre-built Excel skill is relevant to the requested comparison sheet, and a Custom Skill holds the team's scoring rules.
4. The application downloads the finished spreadsheet through the Files API.